**Protection against deleting your home folder from Claude Code**

On macOS, Linux and WSL, an attempt to remove the home folder, the entire disk or a top-level system folder is refused in Claude Code, including when the deletion sits in a script. This protection is absent on self-hosted runners and with a temporary config folder. It comes from the `rm` check introduced in version 2.1.347 (December 14, 2026). Windows got a narrower version in 2.1.348 (December 15, 2026), which refuses an `rm` of the home folder typed directly in a Git Bash command, but not one in a script, `bash -c` or PowerShell.